The toggle **Allow API keys to perform sensitive actions** isn't off in every Claude Console organization. For some organizations, Anthropic enabled it so that existing scripts would keep working. While it's on, API keys can send sensitive Admin API requests, such as changing a member's role, and so can anyone who finds a leaked key. Open https://platform.claude.com/settings/security to see its current state in your organization, and switch it off when nothing relies on it.